# Interactive or automation mode: choosing for the Claude Code GitHub Action

The Claude Code GitHub Action runs Claude Code in GitHub Actions workflows in one of two modes. It works out which one from the workflow configuration: leaving out the `prompt` input gives interactive mode, and providing `prompt` gives automation mode.

**Choose interactive mode when people decide what Claude does and when.** Claude stays idle until it finds the trigger phrase, which is `@claude` by default. The phrase counts in these places:

- a comment on an issue or pull request
- a pull request review
- the title or body of a newly opened issue

This suits one-off requests. A developer might write `@claude fix the TypeError in the user dashboard component` on a pull request, ask `@claude how should I implement user authentication for this endpoint?`, or comment `@claude implement this feature based on the issue description` on an issue. Claude's progress and results show up in a comment on the issue or pull request that triggered it.

**Choose automation mode when the task is known in advance.** Claude carries out the workflow's `prompt` with no mention needed. Output works differently here: Claude can post to the issue or pull request when two things are true, namely that the prompt tells it to post and that it has a tool capable of posting.

| | Interactive | Automation |
| - | - | - |
| `prompt` input | Absent | Present |
| Needs a mention | Yes | No |
| Actor checks | Apply | Apply |

The last row matters for both choices. Before Claude starts, the Action tests the triggering actor with a write access check and a human actor check. If either rejects the actor, the run fails.